While reviewing a junior colleague's pull request for a video support desk, a team lead notices code that starts calls but does nothing when they end. She wants to know what should happen at that point. The Zoom plugin's ui-toolkit/web skill, a reference for the pre-built Zoom Video SDK UI Toolkit, shows the cleanup as one line, where `uitoolkit` is the imported library:

```javascript
uitoolkit.onSessionClosed(() => uitoolkit.destroy());
```

`onSessionClosed` is the listener for the end of a session, and `destroy()` cleans up the UI Toolkit instance. Joining them means the instance is cleaned up once the session ends. The skill treats this as mandatory and states it twice in its must-remember rules: always call `destroy()` on cleanup, and never skip the `onSessionClosed` cleanup. The lead asks her colleague to add the line before merging.